**A colleague told me the Wiley Scholar Gateway Connector for Claude searches journals from every academic publisher. Did she get that right?**

That is broader than how Wiley Scholar Gateway is described in the Claude marketplace. The listing says the Wiley Scholar Gateway Connector searches current literature from Wiley journals, and it names no other publisher. The stated purpose of that search is to deliver evidence-backed answers with complete source metadata, meaning the identifying details of each source. The same listing says Claude's responses are grounded in peer-reviewed sources and carry verifiable citations and DOI (digital object identifier) links. Going by the listing, the literature behind an answer from this connector is current literature from Wiley journals.